A plant with no live connectors can still get a full consolidation from nothing but its folder of scheduled exports, and the result is regarded as complete. The output of such a run should tell the reader which of the sources came from files. This file-only mode is part of `data-consolidate`, the skill in Anthropic's Claude for Manufacturing plugin that joins plant data into one working dataset.